**To cache my tools for Claude I was going to set the cache field directly on the last item of my Python list. Any reason not to?**

There is one. Setting the field in place modifies your original tool definitions, which could cause issues if you reorder the tools later. Claude's prompt caching needs the `cache_control` field on the last tool in the list, and the recommended Python pattern copies both the list and that last tool before adding it:

```python
if tools:
    tools_clone = tools.copy()
    last_tool = tools_clone[-1].copy()
    last_tool["cache_control"] = {"type": "ephemeral"}
    tools_clone[-1] = last_tool
    params["tools"] = tools_clone
```

Here `tools` is your original list and `params` holds the request parameters. The request receives the clone carrying the cache marker, and your own definitions remain untouched.